AWS PrivateLink connects a VPC to the Claude Platform on AWS endpoint by way of an interface VPC endpoint. Create that endpoint in the AWS region of the workspace, using a service name in this format:

```text
com.amazonaws.{region}.aws-external-anthropic
```

For a workspace in `us-east-2`, the service name becomes `com.amazonaws.us-east-2.aws-external-anthropic`. The creation procedure is the one AWS documents for accessing a service through an interface VPC endpoint.